# How to answer four finance questions about agent sessions

Finance teams ask about Claude Managed Agents (beta) at different levels of detail, and each level has its own tool.

## "What did the whole organization use?"

Open the Claude Console. The Usage page is at `platform.claude.com/spending/api-usage` and the Cost page is at `platform.claude.com/spending/cost`. Session usage is already part of the organization totals on both.

## "Which agent uses the most tokens?"

Stay on the Usage page and choose **Agent** under **Group by**. For a scheduled export, call the Usage and Cost Analytics API and group by `agent_id`.

## "What did each session use?"

Use the Usage and Cost Analytics API again, this time grouped by `session_id`.

## "Which account is this usage reported under?"

If your scripts already pull the usage report from the legacy Usage and Cost API, session usage is included there. Group it by `account_id` or by `service_account_id`:

* `account_id` gives the member who started the session. It applies when the session began in the Console, or with a personal key scoped to a single workspace.
* `service_account_id` gives an Anthropic-managed service account (`svac_...`), which covers sessions started with a workspace key or by a deployment.

A script that looks up names for service account IDs needs a fallback for the second group. Anthropic creates one such account in each workspace where sessions run, and the Admin API's service account endpoints don't return it. It is likewise absent from the list of service accounts you created.

To follow up on a single session, read the **Created by** column on the Sessions page (`platform.claude.com/sessions`), which shows who started it.